The install step in Yusuf's pipeline finishes cleanly, yet the shell can't find `claude` when the script stage calls it. He is a backend developer adapting a job that runs on Google's command-line container image.

This is a PATH issue in Claude Code for GitLab CI/CD (beta, maintained by GitLab). The example job for Google Cloud's Agent Platform runs on `gcr.io/google.com/cloudsdktool/google-cloud-cli:slim`. The installer drops `claude` into `~/.local/bin`, and that image doesn't include the directory on its PATH. The job has to add it right after installing:

```yaml
image: gcr.io/google.com/cloudsdktool/google-cloud-cli:slim
before_script:
  - apt-get update && apt-get install -y git && apt-get clean
  - curl -fsSL https://claude.ai/install.sh | bash
  - export PATH="$HOME/.local/bin:$PATH"
```

The first line installs git through apt-get, and the second installs Claude Code. Yusuf had skipped the third line, so he restores it and reruns the pipeline.